**I flip between approving edits by hand and auto-accepting them in Claude Code. Does each flip cost me the cache?**

Moving between the Manual and accept edits permission modes preserves the prompt cache, so the next request still reads the already processed conversation from it. Plan mode needs more care if you use the `opusplan` model setting. With `opusplan`, going into plan mode or coming out of it can amount to a model switch, and a model switch triggers a slow uncached turn. So toggle Manual and accept edits freely, but treat plan mode transitions under `opusplan` as a possible rebuild.